The `<use_interesting_fonts>` prompt in Anthropic's "Improving frontend design through Skills" (November 12, 2025) does more than list fonts. Its closing lines tell Claude how to pair typefaces for high contrast, how far apart to set weights and sizes, and where to load the chosen font from:

```
Pairing principle: High contrast = interesting. Display + monospace, serif + geometric sans, variable font across weights.

Use extremes: 100/200 weight vs 800/900, not 400 vs 600. Size jumps of 3x+, not 1.5x.

Pick one distinctive font, use it decisively. Load from Google Fonts.
</use_interesting_fonts>
```